A solo developer building a language-practice chatbot manages its Claude Managed Agents setup with Terraform and has been committing the state file to the repository that contractors share. Opening the file one day, he finds the agent's full instructions readable inside.

That is how state works with the Anthropic Terraform provider (`anthropics/anthropic`, in beta). Three kinds of content sit in it as plain text: system prompts, memory content and inline skill files. Whoever can read the state can read them, so the state should be stored in a backend that is encrypted and access-controlled. The file that does belong in version control is `.terraform.lock.hcl`.

Secrets are handled separately. They go in write-only arguments, whose names end in `_wo`, fed from variables declared with `ephemeral = true`, and these need Terraform 1.11 or later.